**The Open Targets Connector in Claude: What It Is and What It Reaches**

Drug discovery teams need to decide which biological targets deserve attention for a given disease. The Open Targets connector gives Claude access to the Open Targets Platform for this purpose: identifying therapeutic drug targets and ranking them according to their associations with disease. With the connector in place, a researcher can explore supporting data, prioritize targets and assess disease associations more quickly.

The Open Targets Platform is a tool for the systematic identification and prioritization of potential drug targets. It brings together publicly available datasets and uses them to build target-disease associations and give those associations scores. Alongside the associations, the Platform holds annotation information on several kinds of entity:

- targets
- diseases and phenotypes
- drugs
- variants
- GWAS (genome-wide association studies) and molecular QTL studies
- credible sets

The most relevant relationships among these entities are integrated as well.

The connector is the link between Claude and that body of data. It depends on Claude's support for remote connectors, and it supplies a purpose-built interface and instruction for accessing the Platform's data and analyses and for interpreting them.

Two properties define its technical scope. First, what it exposes is the Open Targets Platform GraphQL API, and the access is read-only, so Claude can retrieve information through it but cannot change Platform data. Second, its coverage extends to every source listed in the Open Targets Platform documentation.